**Q: The commercial-legal onboarding caps each turn at two or three questions. I take it one question with five sub-bullets still counts as one?**

No, it counts as five. The cold-start-interview skill of the commercial-legal plugin, in anthropics/claude-for-legal, defines the limit as 2-3 *answerable prompts* per turn, and subparts are counted. Bundling 5 subparts under a single heading therefore breaks the limit. The skill gives Claude a practical test: can the user answer without scrolling? When the questions don't fit on one screen, there are too many. It also prefers structured tap-through questions where possible, because those require neither scrolling nor typing.